**If I list plain `Edit` as an allowed tool, can the agent edit any file without asking?**

Most files, but not all. In the Claude Agent SDK, a bare-name allow rule, meaning just the tool name with no pattern, auto-approves most calls to that tool:

```python
allowed_tools=["Edit"]
```

Exceptions remain. They include `Edit` and `Write` calls on protected paths in a local session, and the actions that no permission mode auto-approves. A bare entry in `allowed_tools` (`allowedTools` in TypeScript) therefore isn't a guarantee that every call is approved. When you want the approval to cover less, write a scoped rule, which auto-approves the calls matching its pattern.